Anyone looking for the canonical guidance on routing Zoom queries between skills, and for the handoff structure, is sent onward by the short reference "Interview Answer: Routing with zoom-general". That file, part of the partner-built Zoom plugin for Claude in the anthropics/knowledge-work-plugins GitHub repository, closes with the line "Canonical guidance and handoff structure:" followed by a single link. The link leads to the Query Routing Playbook, whose file name is `query-routing-playbook.md`.